Anyone subscribed to a paid Claude plan has access to a way of letting Claude read and work across browser tabs, for example to compare products on different sites. Every paid plan qualifies, but there is a setup step: a browser extension must be installed first. That extension is Claude in Chrome, and after installation it is ready to take requests such as building a product comparison.